**Keeping Claude Code's workflow commands while silencing the keyword**

Suppose you rely on `/workflows`, on saved workflow commands, or on the `ultracode` effort setting in Claude Code, but you don't want a dynamic workflow to start each time the word `ultracode` appears in your prompt. All three of those stay unaffected when you turn off only the prompt keyword trigger. The settings.json key for this is `workflowKeywordTriggerEnabled`, with the value `false`.

```json
{
  "workflowKeywordTriggerEnabled": false
}
```